**Helm or Docker Compose for a Claude Enterprise MCP tunnel: what changes and what stays fixed**

The tunnel stack for an MCP tunnel in Claude Enterprise can be deployed with Helm on Kubernetes or with Docker Compose on a Linux host. This comparison assumes that the stack's setup component creates the certificates.

| Question | Helm | Docker Compose |
| --- | --- | --- |
| Who schedules renewal of the server certificate? | The chart | You |
| How long does that certificate last? | 90 days | 90 days |
| What counts as one tunnel client? | Each pod running the stack | Each host running the stack |

The first row matters most. The server certificate identifies your proxy to Anthropic, and requests fail when it expires, so a Docker Compose team that never schedules renewal loses service at the end of the 90 days.

Other rules apply whichever method you pick.

*Client count.* Pods and hosts draw on one allowance of 4 tunnel clients at a time per tunnel. Past 4, a client might get connected at first and then be turned away at a later reconnection. A change can add a client, so run no more than three, summed over every cluster and host.

*Connect token.* A tunnel client needs a valid one to connect and receive requests. It lasts 90, 180, or 365 days, and requests fail after it expires. An Owner creates the successor, and you replace the old token.

*Server addresses.* The proxy reaches MCP servers over IPv4 only, and by default only in the RFC 1918 private ranges. It refuses an address outside the allowed ranges and logs `IP validation failed`. You can allow another address range for a server that lives elsewhere.